**Q: I'm on my company's Team plan with no billing access. I ran `/usage-credits` from my phone to ask our admin for credits, and she says she never got anything. Why not?**

No request was sent. When a Team or Enterprise member without billing access runs `/usage-credits` from mobile or web over Claude Code Remote Control (the link from the Claude app or claude.ai/code to a session on your machine), the command doesn't send a usage-credits request to the admin.

Sending one requires a confirmation that appears only in the interactive CLI, so the remote command tells you to run it there instead. Go to Claude Code in an interactive terminal, run `/usage-credits`, and complete the confirmation.